**What the Pricing page includes beyond input and output rates**

Pricing is the Claude Platform docs page holding the full price list for Claude models, and that list includes batch discounts and prompt caching rates. The URL is https://platform.claude.com/docs/en/about-claude/pricing. For Claude Opus 5.5, the Batch API takes 50% off input and output, and a cache read costs $0.20 per million tokens (MTok). Cache read prices differ from model to model, so the Claude Opus 5.5 figure should not be reused for another model without checking Pricing.